**Porting environment setup from Java to Go: what's the allowlist field called?** Our Java code for Claude Managed Agents (beta) sets `allowedHosts`. Also, when is that setting actually the thing to look at?

**Answer:** In Go it is `AllowedHosts`. The setting that lists the hosts a Managed Agents environment allows is `allowed_hosts`, spelled `allowedHosts` in the Java and PHP SDKs and `AllowedHosts` in the C# and Go SDKs.

Look at it when code in a `limited` cloud sandbox gets a 403 that names a blocked host; that is the cue to check which hosts the environment allows. It is the wrong place to look for Claude API sandbox-restriction errors, such as messages beginning `Requests sent from a sandbox with restricted network access`. Those come from the Claude API, and the fix is moving the call out of the sandbox.